A bedtime-story app on the Claude API has a switch that pauses story generation. Its developer wants to flip it automatically the moment someone at Anthropic opens or keeps a story, so he wrote a loop that checks for new records every ten seconds.

The loop can fire days after the fact. Those records come from Access Transparency: `anthropic_access` for a human view, and `cmek_preserve` for content preserved beyond the standard retention window. Both are delivered to the Compliance API feed within 2 business days of the access or preservation they record, and the feed should not be treated as a real-time alerting channel.

It works as an audit record to review afterward. He can replace the loop with a scheduled report that shows each event's `accessed_at`, which may be up to 2 business days earlier than the moment the event became visible.